**Where `allowedTools`, `ignorePatterns`, `env` and `todoFeatureEnabled` moved in Claude Code**

As of October 4, 2025, `settings.json` was the place to configure `allowedTools`, `ignorePatterns`, `env` and `todoFeatureEnabled` in Claude Code, because the deprecated versions of these options in `.claude.json` were dropped. IDE users could drag files and folders into chat from the same release, and Bedrock users received a new default Sonnet model:

```
global.anthropic.claude-sonnet-4-5-20250929-v1:0
```

The release responsible was Claude Code 2.0.8.